An error slips past the handler in a genealogy app that writes family-history booklets. The handler tests for `Anthropic.APIError`, and it worked until someone raised `max_tokens` to 30,000 on a non-streaming `client.messages.create()` call.

The error is an `AnthropicError`, which the Anthropic TypeScript SDK (`@anthropic-ai/sdk`) throws when the SDK itself fails. Refusing a long non-streaming request is one example: with `max_tokens` above 21,333 and no `timeout` set, the SDK estimates more than 10 minutes and never sends the request to the Claude API. `AnthropicError` is the parent class of `APIError`, so a check for the child class does not match it. The handler needs a separate branch for `AnthropicError` after the `APIError` test. The recommended fix for the refusal is streaming, with `client.messages.stream()` followed by `finalMessage()`.